**I verified inclusion for everything on my feed. Have I seen every committed event?**

*All the Access Transparency events we pulled from the Activity Feed passed their inclusion proofs, so I figured the set is complete.*

Not necessarily. An inclusion proof shows that one event you were served is present in the transparency log (beta, Claude Compliance API). It can't, alone, show that the feed listed every leaf, that is, every committed event entry, the log holds.

For the full set, read the log's entry bundles. They contain all the leaves, so you can see directly each Access Transparency event that was committed and compare that with what the feed gave you.